Next month an IT administrator rolls Claude Desktop out to two hundred engineers, and she would rather not have each of them judge an unfamiliar server fingerprint on their first remote session.

When Claude Desktop connects through the device's OpenSSH client, OpenSSH's own host key checking applies. A host key is the key by which a server identifies itself, and `ssh` compares it with what is on record. Her job is to get the record in place first: distribute the host keys, or a host certificate authority, to the devices so that each host's key is known before users connect. The certificate authority route suits only the OpenSSH client. Claude Desktop's built-in SSH client doesn't evaluate `@cert-authority` entries and needs a plain entry in `~/.ssh/known_hosts`.